# Annotated request: two refresh rates in one cached Claude prompt

A travel desk sends Claude Opus 5.6 a style guide that almost never changes and a fare summary that is replaced each morning. Prompt caching reuses a prompt prefix across requests, and each `cache_control` marker on a block is an explicit breakpoint.

```json
{
  "model": "claude-opus-5-6",
  "max_tokens": 1024,
  "system": [
    {
      "type": "text",
      "text": "<long style guide>",
      "cache_control": { "type": "ephemeral" }
    },
    {
      "type": "text",
      "text": "<today's fare summary>",
      "cache_control": { "type": "ephemeral" }
    }
  ],
  "messages": [{ "role": "user", "content": "Which fares suit a weekend trip?" }]
}
```

**Ordering.** Prefixes are built in a fixed hierarchy: `tools`, followed by `system`, followed by `messages`, each level extending the earlier ones. Static material (tool definitions, system instructions, context, examples) belongs at the top of the prompt, and `cache_control` shows where the reusable portion finishes. Here the customer's question comes after both markers.

**Why two markers.** Sections with different update rates are a main reason to use several breakpoints. Rarely edited tools next to context refreshed daily is the same pattern. When the fares change, the style guide can still be read from its own entry while that entry is alive. Extra breakpoints also give finer control over exactly what is cached, and they secure a hit when a growing conversation carries its breakpoint 20 or more blocks beyond the last write.

**Limits.** A request holds 4 breakpoints at most. If both system blocks changed together, a single marker on the second would be enough, since automatic prefix checking finds the longest prefix that a prior request already wrote. Claude Opus 5.6 has a minimum cacheable prompt length of 512 tokens.